A clinic supervisor may want to decide, for a given practice area, which intake questions the student-facing skills use, whether their pedagogy posture is assist, guide or teach, and what review gates and cross-plugin checks apply. In the Claude marketplace plugin Legal Clinic, those choices go into a practice-area guide, which the supervisor writes with help from the `build-guide` skill.